To create an agent through Anthropic's Claude API, a developer sends a `POST` request to the agents path of the beta Agents API. To list agents, the developer calls that same path with `GET`. Neither request carries an agent ID in its URL. The API reference titles these operations Create Agent and List Agents, and both live at `/v1/agents`.

```
POST /v1/agents
GET /v1/agents
```